**`POST /v1/organizations/users/{user_id}/sign_out` and single sign-on modes**

`POST /v1/organizations/users/{user_id}/sign_out` is the beta Admin API endpoint that signs a Claude Enterprise member out everywhere without removing them. It works whichever single sign-on mode the organization uses. Read requests share that property: listing members, for example, is unaffected by the mode. This sets both apart from invite creation, role updates, and member removals, each of which returns 400 under certain single sign-on configurations. A sign-out request can still return 400 for another reason, with `cannot_sign_out_primary_owner`.